Workload Identity Federation (WIF) from Google Cloud to the Claude API is set up in three parts. First, the Google issuer, `https://accounts.google.com`, is registered with Anthropic. Second, a Google service account is bound to an Anthropic service account. Third, the running workload exchanges its Google-signed identity token for a short-lived Claude API access token, which it uses to call the API.